**If I don't send a page size when listing rate limits, do I get some default like 20 entries?**

No, you get all of them. On both list endpoints of Claude Platform's Rate Limits API (organization and workspace), `limit` and `page` are optional query parameters. When `limit` is omitted, the response holds every remaining entry and its `next_page` field is `null`, which tells you that nothing is left to fetch.

If you do want smaller responses, `limit` accepts values from 1 to 1,000. A `limit` that cuts the list short makes `next_page` hold a cursor, which you send as `page` on the next call with the same filters. Looping on `next_page` ensures that your client collects every entry in either case.